**How many words fit in a 1M-token Claude context window?**

*I've always used about 750,000 words per million tokens as my rule of thumb. Does it still apply to Claude Sonnet 5.6?*

That figure belongs to older models. Claude Opus 4.7 introduced the current tokenizer, the component that splits text into tokens. On it, 1M tokens is roughly 555k words, or about 2.5M Unicode characters. Models that came before it fit about 750k words in 1M tokens.

For the 1M-token context window of Claude Sonnet 5.6, plan on roughly 555k words. By these estimates, a 700k-word collection fits in 1M tokens on the earlier models but exceeds 1M tokens on the current tokenizer. All of these numbers are approximations.